# Questions and answers: what a Claude Code plugin suggestion looks like

Claude Code suggests a plugin that isn't installed when the session matches one of the `relevance` signals in the plugin's marketplace entry. In the terminal, the marketplace must also be allowlisted in managed settings. These answers use a plugin called `terraform-helpers` from `your-marketplace`, with the topic `Terraform`.

**What appears while Claude is responding?**
A tip below the spinner gives the topic and the install command:

```text
Working with Terraform? Install the terraform-helpers plugin:
/plugin install terraform-helpers@your-marketplace
```

**Can a suggestion show up before I type anything?**
Yes, when the plugin has a `cwd` signal, a working-directory pattern, that matches at session start. The notification is one line:

```text
plugin suggestion: terraform-helpers@your-marketplace · /plugin
```

**What changes in `/plugin`?**
The Discover tab places the plugin above the other results and annotates it with the signal that matched, for example `suggested for this directory` or `suggested for terraform commands`.

**Why was the plugin pinned yesterday but not today?**
The pin happens once: the first time you open the tab while the plugin's signals match. Claude Code stores that in `~/.claude.json`, and from then on `/plugin` shows the plugin in its normal position on that machine.

**How often do the tip and the notification repeat?**
Between them, once every three sessions at most for a given plugin. The session-start notification is retired when their combined count reaches two. Once you install the plugin, you see neither again.